`FileMetadata` is the result of `client.Files.Upload` in the Anthropic C# SDK (12.41.0 or later, called with no beta header). Its `ID` property identifies the file in the Claude Files API, and messages use that identifier to reference the file. Its `ExpiresAt` property reports the expiry and is `null` when the file has none.

```csharp
FileMetadata meta = await client.Files.Upload(new FileUploadParams
{
    File = File.OpenRead("doc.pdf"),
});
Console.WriteLine(meta.ID);
Console.WriteLine(meta.ExpiresAt is null ? "no expiry" : $"{meta.ExpiresAt}");
```